# How to create a Claude Tag bundle and add a credential and a domain in Rust

This procedure uses the beta Claude Tag organization resources of the Anthropic Rust SDK. All calls start from `client.beta().organization().claude_tag()`, send requests to paths under `/v1/organizations/claude_tag/`, take one params struct, and return their response type when awaited. In the snippets, `client` is an SDK client and each `*_params` variable holds a struct of the type named in the comment.

**1. Create the bundle.** The request is `POST /v1/organizations/claude_tag/bundles`, and the result is a `BetaClaudeTagBundle`.

```rust
// bundle_params: BundleCreateParams
client.beta().organization().claude_tag().bundles().create(bundle_params).await
```

**2. Add a credential.** This sends `POST /v1/organizations/claude_tag/bundles/{bundle_id}/credentials` and yields a `BetaClaudeTagBundleCredential`.

```rust
// credential_params: CredentialCreateParams
client.beta().organization().claude_tag().bundles().credentials().create(credential_params).await
```

**3. Add a domain.** The call posts to `/v1/organizations/claude_tag/bundles/{bundle_id}/domains` and returns a `BetaClaudeTagBundleDomain`.

```rust
// domain_params: DomainCreateParams
client.beta().organization().claude_tag().bundles().domains().create(domain_params).await
```

**4. Check the result.** A `GET` on each collection path shows what was added: `credentials().list(CredentialListParams)` returns `Page<BetaClaudeTagBundleCredential>`, and `domains().list(DomainListParams)` returns `Page<BetaClaudeTagBundleDomain>`. For the bundle itself, `retrieve(BundleRetrieveParams)` issues `GET /v1/organizations/claude_tag/bundles/{bundle_id}`, and `update(BundleUpdateParams)` issues `POST` to that same path. Both return `BetaClaudeTagBundle`. To see every bundle, call `list(BundleListParams)`, which sends `GET /v1/organizations/claude_tag/bundles` and returns `Page<BetaClaudeTagBundle>`.

Credentials and domains are two of a bundle's five sub-resources. The other three are `plugins()`, `repositories()` and `targets()`, which are also called on `bundles()` and mapped under `/v1/organizations/claude_tag/bundles/{bundle_id}/`.